**Telling the upgrade terminal how our stack is put together**

*Question:* New to this deployment. Whoever built our self-hosted Claude Managed Agents stack on Docker Compose gave it its own project name and added `docker-compose.egress.yml`. What must I export before upgrading?

*Answer:* Two variables, in the terminal used for Compose commands. Export the custom project name as `COMPOSE_PROJECT_NAME`. Then, since the stack has an extra Compose file, put the complete file list in `COMPOSE_FILE`:

```bash
export COMPOSE_FILE=docker-compose.yml:docker-compose.egress.yml
```

Complete means that `docker-compose.yml` is included, as shown. Check whether there's also a `docker-compose.override.yml`, and if so, add it to the list too.